**Q: How do Anthropic's own engineers use Claude Code day to day, especially when they switch teams?**

Anthropic says in its Enterprise AI Transformation Guide that Claude Code is its engineers' first stop for any development task, from bug fixes to feature development to running analysis. When an engineer rotates onto a new team or works in unfamiliar code, they use Claude Code to understand quickly which files need modification and what changes are required. By Anthropic's account, this eliminates hours of manual navigation through the codebase. It also removes the tedious step of copying code snippets into Claude.ai to give the model context.